**Came back from lunch to 401s. Did someone revoke my admin role?**

*I signed in with `ant` this morning to edit Claude federation issuers through the Admin API, and now nothing authenticates.*

Rule out expiry first, since interactive `org:admin` tokens from the `ant` CLI are short-lived. Refresh the token by repeating the export in your administration shell:

```bash
export ANTHROPIC_AUTH_TOKEN=$(ant auth print-credentials \
  --profile admin --access-token)
```

Retry the request. Should it still return 401, sign in again using whichever `ant auth login` command you originally ran, either the `--admin` form or the `--scope "org:admin"` form. Follow the login with the same export, because the shell keeps sending the value in `ANTHROPIC_AUTH_TOKEN` until you replace it.